The variable `ANTHROPIC_AUTH_TOKEN` has a side effect to know about before you test Claude Platform OAuth linked billing (beta). A cURL call to `GET /v1/user_profiles/{id}` reads the operator service account's access token from it:

```bash
-H "authorization: Bearer $ANTHROPIC_AUTH_TOKEN"
```

The Anthropic SDK and CLI also pick the variable up, and they would use it in place of Workload Identity Federation. Set it only where you run cURL.